Asking a server for completion options in version 2026-07-28 of the Model Context Protocol (MCP) takes three mandatory parameters. The client supplies `ref`, a prompt or resource template reference, along with `argument` and `_meta`, which is a `RequestMetaObject` and cannot be skipped. Only `context` may be omitted, as it is below. This set of `completion/complete` parameters is typed `CompleteRequestParams`.

```json
{
  "_meta": {
    "io.modelcontextprotocol/protocolVersion": "2026-07-28",
    "io.modelcontextprotocol/clientInfo": { "name": "ExampleClient", "version": "1.0.0" },
    "io.modelcontextprotocol/clientCapabilities": {}
  },
  "ref": { "type": "ref/prompt", "name": "code_review" },
  "argument": { "name": "language", "value": "py" }
}
```